"Ask for approval before deleting files" is the wording to give Claude Fable 5.2 when the model should keep responsibility over file deletion. It replaces "never delete files", because Claude Fable 5.2 treats an instruction that contains "never" as absolute. The approval phrasing makes the exception explicit:

```text
ask for approval before deleting files
```

Your own confirmation step for risky or irreversible actions should remain in place as well.